Seven hex colors and one typeface define the default look of Word tear sheets made by the S&P Global plugin's tear-sheet skill. The navy 1F3864 is PRIMARY and 2E75B6 is ACCENT. Tables use D6E4F0 as TABLE_HEADER_FILL, F2F2F2 as TABLE_ALT_ROW and CCCCCC as TABLE_BORDER. White, FFFFFF, is HEADER_TEXT, and 666666 is FOOTER_TEXT. The skill's docx-js component code gathers these values in a constant named `COLORS`, read as `COLORS.PRIMARY` and so on, and it sets the typeface separately:

```javascript
const FONT = "Arial";
```